**Q: Where does a Claude Code plugin declare an outside tool server it wants to connect to?**

In a file called `.mcp.json` at the top level of the plugin. It configures integration with external tools through the Model Context Protocol (MCP). The README for the example-plugin in Anthropic's `claude-plugins-official` repository offers this template:

```json
{
  "server-name": {
    "type": "http",
    "url": "https://mcp.example.com/api"
  }
}
```

Each server appears under its name as the key, and its entry holds a `type` and a `url`. In the template the type is `http`, while `server-name` and the address `https://mcp.example.com/api` are placeholders that stand in for a real server's name and URL.